# Before and after: a tool description written for code

With programmatic tool calling on the Claude API, tool results go to Python code that Claude wrote, running in a code execution container. That code has to parse the result, so the description should say what comes back.

**Before:** `"description": "Execute a SQL query against the database"`. Nothing here states the output format.

**After,** as the `tools` list for the Python SDK's `client.messages.create` with `model="claude-opus-5-6"`:

```python
tools = [
    {"type": "code_execution_20260120", "name": "code_execution"},
    {
        "name": "query_database",
        "description": (
            "Execute a SQL query against the sales database. "
            "Returns a list of rows as JSON objects. "
            "Purchase rows include a numeric revenue field."
        ),
        "input_schema": {
            "type": "object",
            "properties": {"sql": {"type": "string"}},
            "required": ["sql"],
        },
        "allowed_callers": ["code_execution_20260120"],
    },
]
```

When a description says that the tool returns JSON, a supported model such as `claude-opus-5-6` attempts to deserialize and process the result in code. More detail about the output schema helps it handle the response programmatically. The generated code can then look like this:

```python
import json

rows = json.loads(await query_database({'sql': '<sql>'}))
top_customers = sorted(rows, key=lambda x: x['revenue'], reverse=True)[:5]
print(f'Top 5 customers: {top_customers}')
```

The tool appears as a function that takes one dict of arguments and is awaited. The code parses the returned text, sorts on `revenue`, and prints five rows instead of the whole table.

Two other parts of the definition make this possible. The `code_execution` tool is present, at version `code_execution_20260120` (the earliest that works), and `allowed_callers` names it as the context that can call `query_database`. The list holds a single caller, which is the recommended practice: choosing either `["direct"]` or `["code_execution_20260120"]` guides Claude more clearly than enabling both.